**Analytics in the Webflow plugin for Claude**

The Webflow plugin for Claude includes an "Analyze and measure" capability, as its Claude marketplace listing puts it. A user can ask about a site's traffic, its top pages and its engagement over time, and the answer arrives in conversation. Webflow, the platform the plugin connects to, is a visual platform for building and running professional websites.